`AuthServiceEventListener.cpp`, `MeetingServiceEventListener.cpp` and `MeetingRecordingCtrlEventListener.cpp` are the three C++ event listener templates in the Windows Meeting SDK reference of the partner-built Zoom plugin, which lives in Anthropic's knowledge-work-plugins GitHub repository. An event listener here is a class whose methods handle notifications from the Zoom Meeting SDK. The first template covers authentication, login and identity expiry, the second covers meeting status and related notices, and the third covers recording status and recording privileges. Each file includes its own header and `<iostream>`, as in this one:

```cpp
#include "AuthServiceEventListener.h"
#include <iostream>
```